A new project that wants the current Haiku model should look at Claude Haiku 5.5. The earlier Haiku release from October 15, 2025 has not been retired: it is active but classed as legacy, with retirement set for not sooner than October 15, 2026. Users of that earlier release can keep calling it for now and are encouraged to consider moving to Claude Haiku 5.5. The legacy model in question is Claude Haiku 4.5.